**I've used signed notes before, so I computed the key ID from the name plus the key, as for Ed25519. Why doesn't it match Anthropic's `key_hash`?**

The Access Transparency transparency log (beta, Compliance API) uses a different rule. The base signed-note format defines a name-dependent key ID for Ed25519 keys, but `key_hash` here follows the ECDSA note-verifier encoding. Hash the DER `SubjectPublicKeyInfo` with SHA-256 and keep the first 4 bytes. Those are also the first 4 bytes of the key's `fingerprint` field.

Since only key bytes go into the hash, `key_hash` stays the same whatever the origin, the log name `axt.anthropic.com/<organization UUID>`.

Treat the value as a selector. It pairs a checkpoint's signature line with an entry from `GET /v1/compliance/transparency_log/keys`, and it is not an identity for the key.